Make every selection in one sitting when you turn on the Enterprise Frontier Safeguards beta for a Claude Platform on AWS workspace. Start with the feature's card, continue by choosing your bucket in each of the two storage settings, and then decide on the optional customer-managed key, which is an encryption key you own. Saving is the fourth and last action, done once. Until then, don't navigate away from the place where all of this happens: the workspace's Data retention page in the Claude Console.